**Uploads without idempotency in the Plugins API**

Sending the same upload twice to the Claude Platform Plugins API can leave two copies of the same files. No endpoint, including Create a plugin and Create a version, accepts an `Idempotency-Key`, and an individual version cannot be deleted afterward. A client must therefore decide whether a failed upload was stored before it resends. Those checks are reads, so the API key needs a read scope together with `write:plugins`.

For one request, several responses settle the question:

- `400`, `401`, `403` and `413`: nothing was stored, and the cause needs fixing.
- `429`: nothing was stored. Resend once the `retry-after` time has passed.
- `503` with `error_code: "registration_pending"`: the upload was stored.
- Another `5xx`, or no response at all: it might have been stored, so check first.

One call is not always one request, however. The SDK and the `ant` CLI resend failed requests by default, up to three sends per call, and report only the final response. An earlier attempt may have stored the files even when the final response says nothing was stored. A final `429`, or a `409` without an `error_code`, calls for a check before any resend.

Setting the retry count to `0` on the uploading client restores one request per call. The setting is `max_retries`, with these names in other SDK languages:

| Language | Name |
| --- | --- |
| TypeScript, PHP | `maxRetries` |
| Java | `.maxRetries()` |
| C# | `MaxRetries` |
| Go | `option.WithMaxRetries()` |

The `ant` CLI cannot have its retries switched off.